A developer who wants less reasoning from Claude Sonnet 5.6 may first try to disable thinking, then try to cap it with a small token budget. Each attempt ends in a 400, and the same happens on Claude Opus 5.6 and Claude Opus 5.5. In Anthropic PHP SDK terms, `thinking: ['type' => 'disabled']` fails at every effort, and `['type' => 'enabled', 'budgetTokens' => N]` fails too. The setting that does adjust how deeply these three models think starts at `medium` when unspecified: it is the effort passed in `outputConfig:`.